For Claude API Workload Identity Federation to work, a party outside Okta must be able to validate the workload's token. That is impossible for tokens issued directly by the Okta org authorization server, since Okta makes no signing keys available for them. A quick check is the request path: `/oauth2/v1/token` without any server ID points to the org server. Switching to a server under `/oauth2/<auth-server-id>`, or to `/oauth2/default`, solves the problem, and both are what Okta calls a custom authorization server.